**I assumed any update to my lead agent would refresh its subagents to their latest versions. I edited the system prompt and nothing changed. What's the right way?**

An update to a Claude Managed Agents (beta) lead agent that doesn't send the subagent list leaves the existing pins alone, so a prompt-only edit keeps delegating to the same versions. To switch to a newer version of a subagent, update the lead so that `subagents.predefined_agents` in its `multiagent` block references that version. This entry pins version 2 explicitly:

```json
{ "type": "agent", "id": "agent_01Lm4cV8yQ2tNs7XbKdR5h", "version": 2 }
```

An entry without `version` also works: when an update sends the list, that reference is pinned to the agent's latest version at that time. Either way, the list itself has to be part of the update.